**Automated security reviews in Claude Code: an overview**

On August 6, 2025, Anthropic introduced automated security reviews in Claude Code. The release had two parts, a GitHub Actions integration and a new `/security-review` command. With either one, a developer can ask Claude to identify security concerns and then have it fix them.

Anthropic explained the launch by pointing to a change in how software gets written. Developers increasingly rely on AI to ship faster and to build more complex systems, and the company argued that this makes code security even more critical. The two features were designed to fit security reviews into workflows that developers already use, with the aim of catching vulnerabilities before they reach production.

The command operates at the terminal. It runs an ad-hoc security analysis before code is committed. Once it is run in Claude Code, Claude searches the codebase for potential vulnerabilities and gives a detailed explanation of any issue it finds.

The GitHub action operates on pull requests (PRs). After it has been configured, it triggers automatically when a new pull request is opened and reviews the code changes for security vulnerabilities. Any concerns appear as inline comments on the PR, and those comments include recommendations for fixes.

At the time of the August 6, 2025 announcement, both features were available to all Claude Code users.